**Q: Does Claude Tag in Slack have commands? Mine seems stuck and I can't tell if it's still working.**

Yes. Send @Claude followed by the exact command word:

```
@Claude !status
```

`!status` asks whether Claude Tag is still working, and only you can see the answer. If the session is stuck or has the wrong context, `@Claude !restart` resets it.

The other everyday commands are:

- `!mute` quiets a thread and `!unmute` undoes that. Muting is per thread by design.
- `!configure` returns the link to the current channel's Configure page.

The full list also includes `!fork`, `!help`, `!feedback` and `!scheduled`.